`docker compose restart mcp-proxy` restarts the proxy of an MCP tunnel on Claude Platform (research preview), and it should follow any edit to `config.yaml` or to its `routes`. Helm deployments use `helm upgrade` for the same purpose. Skipping the restart is one of two causes of the proxy log line `no route for host`. The second is a `tunnel_domain` value that doesn't match the assigned domain; copy the exact domain from the tunnel detail page and restart.